**Champion Kit in the Claude desktop app**

The Champion Kit plugin can be added from the Claude desktop app in four steps. First, open the **Code** tab and start a local session. Second, click **+** next to the prompt box and select **Add plugins**; if the menu shows **Plugins** instead, select it and then **Browse plugins**. Third, find `champion-kit`, select it and choose a scope, where the user account is the usual choice. Fourth, type `/champion-kit:` in the prompt box to see the commands.